**Q: How do clients find out that my MCP server takes client credentials tokens? And do I have to announce it?**

Announcing it is optional, though recommended for discoverability. To advertise support for the OAuth Client Credentials extension, which handles machine-to-machine authentication in MCP, add its identifier with an empty object under `result.capabilities.extensions` in your server's `server/discover` response:

```jsonc
{
  "jsonrpc": "2.0",
  "id": 1,
  "result": {
    // Other fields...
    "capabilities": {
      "extensions": {
        "io.modelcontextprotocol/oauth-client-credentials": {},
      },
    },
  },
}
```

Advertising is the only optional step on the server side. Validating each request's token and audience, and checking its scopes, are required whether or not you list the extension.